**Glossary of defined terms in the GNU General Public License version 3**

These definitions come from the GPL text that the anthropics/skills repository reproduces in its third-party notices for FFmpeg.

**Modify.** To copy from or adapt all or part of a work in a fashion requiring copyright permission. Making an exact copy does not count.

**Covered work.** Either the unmodified Program, meaning any copyrightable work under the license, or a work based on the Program.

**Propagate.** To do anything with a work that, without permission, would make one directly or secondarily liable for infringement under applicable copyright law. Executing it on a computer and modifying a private copy are excepted.

**Convey.** Any kind of propagation that enables other parties to make or receive copies. Mere interaction with a user through a computer network, with no transfer of a copy, is not conveying.

**Source code.** The preferred form of a work for making modifications to it.

**Object code.** Any non-source form of a work.

**Standard Interface.** An interface that is an official standard defined by a recognized standards body or, for interfaces specified for a particular programming language, one widely used among developers working in that language.

**Appropriate Legal Notices.** An interactive user interface displays these to the extent that it includes a convenient and prominently visible feature that shows an appropriate copyright notice and tells the user three things: there is no warranty (except to the extent warranties are provided), licensees may convey the work under the license, and how to view a copy of the license. A prominent item in a menu or other list of user commands or options meets the criterion.